**Our close workbook is big, and I only want one tab checked for bad formulas. Does the spreadsheet audit in Month End Closer have to go through the whole thing?**

No, you can narrow it. The audit-xls skill in the Month End Closer plugin, listed in the Claude marketplace, audits a spreadsheet for formula accuracy, errors and common mistakes, and it works at three scopes: a selected range, a single sheet or the entire model. Your case is the single-sheet scope. For a few suspicious cells, a selected range is enough. Auditing the entire model includes financial-model integrity checks, such as whether the balance sheet (BS) balances.